**`CreateShareRender`**

`CreateShareRender` is the Custom UI manager method in the Zoom Meeting SDK for Windows that creates the share render, a separate SDK child window used to display screen shares. It takes the parent window handle and a rectangle. In the pattern shown by the partner-built Zoom plugin in anthropics/knowledge-work-plugins, the app attaches a listener with `SetEvent` and then hides the window until a participant shares:

```cpp
pMgr->CreateShareRender(&pShareRender, hParentWnd, rc);
pShareRender->SetEvent(&shareListener);
pShareRender->Hide(); // Hidden until someone shares
```